# Memo to Finance: What a $139 Estimate for a Claude Managed Agents Run Covers

Engineering has proposed a code-defect search in which a Claude Opus 5.5 orchestrator delegates parts of the code to Claude Sonnet 5.5 subagents. The reference figure, $139 USD per run, is the mean of ten runs on Anthropic's internal defect-search benchmark.

**What the money bought.** The pairing reached a mean F1 score of 0.831. Claude Sonnet 5.5 alone reached 0.760 for $103, which is 7.1 points lower. Compared with Claude Opus 5.5 alone at `medium` effort, the pairing cost 31% less and scored 0.4 points higher, with a 95% interval from 1.1 lower to 1.9 higher.

**What spending more bought.** Set aside Claude Fable 5.2, and every pair of configurations scoring above 0.80 had overlapping score ranges. The pairing was the cheapest of that group; Claude Fable 5.1 alone at `high`, at $716, was the most expensive.

**What the figure includes.** It is the list cost of the run's Claude Managed Agents sessions, meaning tokens with prompt caching plus session runtime. It excludes an extra check on tool calls that belonged to the evaluation's safety setup. One comparison figure has its own caveat: five runs of Claude Opus 5.5 at `high` partly used the 1-hour cache duration, whose writes cost more, and were priced only from token counts at 5-minute cache prices.

**How stable the figures were.** They moved between months in 2026. Claude Fable 5.1 with Claude Haiku 5.5 subagents cost $85.77 per run in October and $89.06 in November. Scores moved too: Claude Sonnet 5.5 alone scored 0.783 to 0.788 in three October runs, and all seven November runs fell below that, at 0.669 to 0.775. The cause is not known, and all ten runs count toward the 0.760 mean.